**Q: Can you explain why programmatic tool calling is marked as ineligible for zero data retention? My tools run on my own servers, so I expected it to qualify.**

Where your tools run doesn't change the status. In programmatic tool calling on Claude Platform, the script that Claude writes to call those tools runs in a code execution container, the same sandbox that the code execution tool uses. Data in those containers, including execution artifacts and outputs, is retained for up to 30 days. That retention period is why the feature does not qualify for zero data retention (ZDR). The status covers `/v1/messages` requests that use the `code_execution` tool, which programmatic tool calling requires at version `code_execution_20260120` or later.